On Monday a data engineer's benchmark prints one cost ratio, on Tuesday the unchanged script prints another, and he starts hunting for a bug. His script compares a Claude Managed Agents (beta API) orchestrator team, meaning a frontier planner with cheap worker threads, against a solo frontier agent on the same question. It prints the solo session's cost divided by the team session's cost:

```python
print(f"solo / split cost ratio on this pair of runs: {solo_cost / split_cost:.1f}x")
```

The movement in this Python output is expected. Token volumes vary from run to run, so any single solo/split ratio is only one sample. The cost structure is the stable part: workers bill the heavy reading at the cheap rate in parallel, and the solo agent bills it at the frontier rate. His report should describe that structure and label each ratio as one sample.